`ZoomCCItem` configures a single channel in the Contact Center iOS patterns of the Zoom plugin, a partner-built plugin in Anthropic's knowledge-work-plugins repository. Its `sdkType` is `.chat`, `.video` or `.scheduledCallback`. The identifying field depends on the channel: chat and video items set `entryId`, whereas the scheduled callback item sets `apiKey` instead.

```swift
let item = ZoomCCItem()
item.sdkType = .video
item.entryId = videoEntryId
```

```swift
let item = ZoomCCItem()
item.sdkType = .scheduledCallback
item.apiKey = callbackApiKey
```